**I've been administering Claude Code Review for a while, and one repository's review count doesn't line up with its Review runs setting. Can something else affect when reviews happen?**

Check whether that repository contains a Claude Approvals policy file. **Review runs** is the per-repository setting that normally decides how many reviews a pull request gets, but a policy file can shift the count in both directions. Reviews can start that the setting on its own wouldn't have started, and automatic reviews can stop.

Other things also move the number. The comment commands `@claude review` and `@claude review always` can add reviews, and automatic reviews skip drafts and pull requests from forks.